`client.messages.count_tokens` in the Anthropic Python SDK can measure how a file's Claude token count has changed since git HEAD. A `count` helper returns `input_tokens` for a piece of text against `claude-opus-5-6`. The committed version of `CLAUDE.md` comes from `git show HEAD:CLAUDE.md`, the current version is read from disk, and the script prints the difference.

```python
from anthropic import Anthropic
import subprocess

client = Anthropic()
def count(text: str) -> int:
    return client.messages.count_tokens(
        model="claude-opus-5-6",
        messages=[{"role": "user", "content": text}],
    ).input_tokens

before = subprocess.check_output(["git", "show", "HEAD:CLAUDE.md"], text=True)
after = open("CLAUDE.md").read()
print(count(after) - count(before))
```